**Q: Someone clicks "approve" in my UI for a Claude Managed Agents custom tool call. What do I send first, the result or the approval?**

The approval goes first. For a custom tool call whose `evaluated_permission` is `ask`, follow this order after approving:

1. Send the `user.tool_confirmation` event.
2. Run the tool in your application.
3. Send its `user.custom_tool_result` event.

That sequence has a gap. If an interrupt closes the call while the person is still deciding, a client that does only these three steps will run the tool anyway. For a client that real users depend on, add a check between steps 1 and 2: run the tool only once the server echoes your `allow` confirmation on the event stream.